An engineer at a game studio has a working Python prototype on the Claude API, in which an agent inspects crash logs. The prototype uploads each log and then mounts it in the session's sandbox for the agent to read. The studio now wants to run the agent on Amazon Bedrock, and the engineer assumes that this upload line carries over unchanged:

```python
file = client.files.upload(file=Path("crash.txt"))
```

That assumption needs revisiting. The line calls the Files API, and on Amazon Bedrock, Claude Managed Agents sessions get their files without the Files API. File support for Managed Agents is available in beta on Bedrock, so the agent can still work with files there, but by a different route. The engineer should plan the file-delivery step from Anthropic's guide to Claude Managed Agents for Amazon Bedrock, which explains how sessions receive files on that platform.